A museum's ticketing team generates a nightly attendance summary with `claude-opus-5-6` on the Claude API. After the developer let Claude look up sales from its own Python scripts, the job began saving a one-line intro in place of the report.

The job mistook a pause for an ending. With programmatic tool calling (code execution tool `code_execution_20260120` or later), the API halts when Claude's code calls your tool and returns `"stop_reason": "tool_use"`. The `content` can hold text, a `server_tool_use` block with the script in `input.code`, and the `tool_use` block to answer. A `container` object comes with it.

```json
{
  "role": "assistant",
  "content": [
    {"type": "text", "text": "I'll pull today's ticket sales."},
    {"type": "server_tool_use", "id": "srvtoolu_abc123", "name": "code_execution",
     "input": {"code": "print(await query_database({'sql': '<sql>'}))"}},
    {"type": "tool_use", "id": "toolu_def456", "name": "query_database",
     "input": {"sql": "<sql>"},
     "caller": {"type": "code_execution_20260120", "tool_id": "srvtoolu_abc123"}}
  ],
  "container": {"id": "container_xyz789", "expires_at": "2026-01-20T14:30:00Z"},
  "stop_reason": "tool_use"
}
```

Run the tool, then send its result with that container ID so the script can finish.